# Decision Guide: When and How to Run a Pattern Consistency Audit in Claude Cowork

**Are you about to propose a new interface pattern?**
Run a pattern consistency audit first. This Claude Cowork use case for designers is estimated at about 10 minutes. Claude gathers every surface in the product that already solves the problem and advises which pattern to reuse. The check belongs before a new pattern enters review.

**Which connector answers your question?**
Each tool that Claude uses needs its own connector, and you keep control of permissions and access.

| You need to know | Connector |
|---|---|
| Where the pattern appears in component libraries and shipped files | Figma |
| Where the pattern is implemented in the product | GitHub |
| Who owns the surface that implements it | GitHub |

**Will you run the audit more than once?**
For a single check, a prompt is enough. For repeated use, ask Claude to save the audit as a custom skill named `/pattern-audit`. Specify that the skill accepts a pattern name, looks for existing instances in Figma, the codebase and Amplitude, and writes a side-by-side comparison with a reuse recommendation to `Design-system/Audits/<pattern>.md`. Only the pattern name changes from one run to the next.

**Should other designers run it too?**
Share the customized skill. It brings along your component inventory, ownership map and performance lookups, so a teammate can run the identical check with one line before the design crit. Consistent use keeps the design system from growing multiple solutions to the same problem.